So that common requests need not be rebuilt from scratch, Anthropic's analytics agents have a dozen reusable analysis patterns on hand, including funnel analysis, retention curves and rate decomposition. The same package captures a senior analyst's workflow in four steps: clarify the question, locate sources through the knowledge skill, run the query, and pass the result through adversarial review sub-agents in a loop. Anthropic's data team calls it the runbook skill in "How Anthropic enables self-service data analytics with Claude," published June 3, 2026.